Leading a Working Group as WG Lead, facilitating an Interest Group as IG Facilitator, or opening a pull request on the Model Context Protocol (MCP) specification repository all become possible at the same rung of the Contributor Ladder. At that rung a person joins the project's GitHub organization, gains triage rights, can have issues and pull requests assigned to them, and can issue review commands like `/lgtm`. The role that grants these privileges is Member.